A compliance officer at a regional brokerage hears that the operations team wants an agent to go through new-client paperwork. Her first question is whether the software will be approving or rejecting clients in her place.

It will not. The KYC Screener (`kyc-screener`), a managed-agent template in Anthropic's `anthropics/financial-services` GitHub repository, handles the preparatory work of know-your-customer (KYC) onboarding. It parses the onboarding documents, runs the rules engine, screens for sanctions matches and for politically exposed persons (PEP), and flags gaps. It then recommends a risk rating.

The template's README marks the limit under "Not guaranteed": "this agent recommends a risk rating; the compliance officer decides." She therefore receives the screening results, the flagged gaps and a suggested rating as input, and the decision on each client stays with her.